`JsonValue.Visitor` in the Anthropic Java SDK handles a `JsonValue` whose JSON type isn't known in advance. Pass a visitor to `accept(...)` and override the methods for the types you expect: `visitNull()`, `visitBoolean(boolean value)`, `visitNumber(Number value)`, `visitMissing`, `visitString`, `visitArray` or `visitObject`. Any method left unimplemented delegates to `visitDefault`, which throws unless you override it too. Here `jsonValue` is a `JsonValue`:

```java
String result = jsonValue.accept(new JsonValue.Visitor<>() {
    @Override
    public String visitNull() {
        return "It's null!";
    }

    @Override
    public String visitBoolean(boolean value) {
        return "It's a boolean!";
    }
});
```